The Enterprise seat is the single seat type on the Claude Enterprise plan. It is priced per user per month and billed annually. One seat gives its user access to Claude on web, desktop, and mobile, plus Claude Code and Cowork. Price and plans are subject to change at Anthropic's discretion. Organizations that currently use Chat and Chat + Claude Code seats, or Standard and Premium seats, have their own plan-specific terms.